Students on a coding course hand in each assignment as a single compressed bundle. The developer of the grading helper unpacks every bundle on her own server and then sends the pieces one at a time, which is tedious for larger projects.

With Claude Managed Agents, currently in beta, the bundle can go in whole. Archives such as `.zip` and `.tar.gz` can be mounted in the session's sandbox, and the agent can extract them using bash. In Python, with an `agent` and an `environment` already created:

```python
file = client.files.upload(file=Path("submission.zip"))

session = client.beta.sessions.create(
    agent=agent.id,
    environment_id=environment.id,
    resources=[
        {"type": "file", "file_id": file.id, "mount_path": "/submission.zip"},
    ],
)
```

The archive appears at `/mnt/session/uploads/submission.zip`. It is a read-only copy, so unpacking it means writing the contents to new paths in the sandbox.